An engineering lead at a logistics firm already knows one way to customize Claude Code: his team uses add-ons that alter its behavior. A teammate asks him whether changing the appearance of the coding screen calls for a separate mechanism.

The same mechanism covers both. Those add-ons are called mods. Mods could already change what Claude Code does, and the desktop theming update, announced in the Claude changelog as "Theme Claude Code on desktop", extended them so that they can also change how the Code tab in the Claude desktop app looks. That includes the tab's colors, light or dark mode, and a backdrop behind the conversation. His teammate can begin by asking Claude in a local Code tab session to make a mod; color changes require Claude Code 2.1.324 or later.